While updating an inventory of where work data lives, an IT security manager at a home-care agency leaves staff laptops off the Claude row. He assumes that everything members do with Claude is held by Anthropic.

The laptops belong on the list. Claude Code (local mode), which runs in the terminal and in the Code tab of Claude Desktop, and Cowork (local mode), which is Cowork in Claude Desktop, both store session data on members' computers. His Enterprise organization has the unified HIPAA configuration, so its Business Associate Agreement can cover these features, yet securing and deleting that local data is the organization's responsibility.

In practice he keeps full-disk encryption on for those computers and wipes a computer when a member leaves. Automatic cleanup exists, but it runs only when a member opens the app.